**I invited my Claude Code bot to our Discord server. Do I give the plugin the server's ID so it starts answering in all the channels?**

No. The Claude Code Discord plugin leaves guild channels (channels in a server) off by default, and you opt in to each one individually. The key is the channel's snowflake, its numeric ID, and not the guild ID:

```
/discord:access group add 846209781206941736
/discord:access group rm 846209781206941736
```

The first line enables a channel and the second disables it. Threads are the one case that needs no entry of its own, since a thread inherits the opt-in of its parent channel. To get a channel's ID, enable Developer Mode in Discord, right-click the channel and choose Copy Channel ID.